A meal-planning agent on the Claude API has a long system prompt of recipe rules that never changes, followed by a conversation that lengthens every turn. The developer has been moving cache markers around by hand on each request and is unsure where they belong.

Those markers are cache breakpoints, which mark where a cacheable prefix of the request ends. For multi-turn agents, the recommended placement combines two pieces. First, one explicit breakpoint goes on the static system prefix, here the recipe rules. Second, top-level automatic caching covers the conversation tail, the growing run of recent turns.

The split matches how the request behaves: the fixed part gets a fixed marker, and the part that keeps extending is handled automatically. This combination applies where automatic caching is available, so the developer should confirm availability before removing the hand-placed conversation markers.